Ten to 25 lines is the size the html-plan skill sets for a code exhibit. Four attributes adjust its display: `collapsed` to begin closed, `caption` for a line below the header, `wrap` for soft-wrapping and `hl="4-5,9"` for highlighting. To explain a particular line, the author attaches a one-clause note by its gutter number, using `old="N"` if the line was removed, with `tone="info|warn|risk|ok"`. That note is a `doc-pin`, and it sits in a `doc-code` block of html-plan, a plugin in Anthropic's claude-plugins-community repository.

```html
<doc-pin line="27" tone="warn" title="Throws on a refused address">The worker must catch this.</doc-pin>
```